When Anthropic has verified a developer's identity, plugins from that developer in the Claude marketplace can show the developer tier Verified. The tier refers to the developer's identity. One plugin marked this way is Convertfile, the plugin for converting a picture, a sound or a text file, made by "system operator".